Anthropic's guide "Zero Trust for AI Agents" says that unique identifiers alone are "a labeling exercise." Its entry-level Foundation tier now requires agent identifiers to be cryptographically rooted so that identity forgery is actually hard. Cryptographic identity, the guide states, is what makes non-repudiation possible. Hardware-backed identity is stronger still, and Anthropic increasingly recommends it as the target state for any production system reachable from the internet.